A developer who maintains a climbing gym's membership app writes code with Claude Code and has just been given access to the company's self-hosted Claude Managed Agents server. After running `cma-server-admin login`, his machine holds a new `ant` CLI profile, `cma-server`, tied to a token from the company's identity provider. He wonders whether it matters which profile is the default.

It does for anyone who also uses Claude Code. When `cma-server` is the default profile, Claude Code can send his token to the Claude API. He makes sure that a different profile is the default, and names the server's profile only when he needs it, by passing `--profile cma-server` to `ant` commands (`ant beta:worker` commands ignore that flag).

He also runs Claude Code outside the terminal where `ANTHROPIC_BASE_URL` points to the self-hosted server, because Claude Code reads that same variable.